**Rotate Tunnel Token (Claude Admin API)**

Rotate Tunnel Token is a beta endpoint of the Claude Admin API, called as follows:

```
POST /v1/organizations/tunnels/{tunnel_id}/rotate_token
```

It acts on one MCP tunnel, identified by `tunnel_id`. The call invalidates that tunnel's current token for new connections and sends back a fresh token value in the response. The endpoint is deprecated: `/v1/tunnels` on the Claude API supersedes it, and it will be removed after a migration window.